**Noun contract (Claude Code mods)**

A noun contract is the `types/index.d.ts` file of a Claude Code mod. A mod is a plugin whose behaviour lives in a hooks module of functions shaped `($, e, next)`, and a noun is a member of `$`, such as `$.telemetry`. When a mod adds a noun to `$` in the `engine.create` fold, it owns that noun's types and keeps them in this one file. The contract is a declaration file with no imports. It exports the types that make up the noun, each named for the noun, and it declares the noun on `EngineInterface` in `claude-code`.